At a hotel chain, a developer is connecting Claude to an internal room-inventory service. The network team asks which connections will stay open while the integration runs, because it only approved `api.anthropic.com` and assumed that one hostname covered everything.

It does not cover runtime. In the MCP tunnel stack for Claude Enterprise, the component named `tunnel-client`, the tunnel client, uses two other destinations:

- `elm.relay.anthropic.com`
- `maple.relay.anthropic.com`

Both are outbound connections on port 443 over TCP. They are used at runtime and they are long-lived, so the network team should expect them to remain open instead of appearing as brief requests. The developer asks for an egress rule that allows both hostnames on TCP 443 from wherever the tunnel client runs. No inbound rule accompanies it.